A burst of Claude API traffic can lead some of an organization's requests to run at standard tier even though the organization has an existing capacity commitment. The reason is that Anthropic grants prioritized handling to a request when the organization has enough committed throughput for it, counted per minute in input tokens and in output tokens. Without sufficient capacity, the request goes ahead at standard tier. The throughput being checked is called Priority Tier capacity, part of the legacy service tiers feature; new commitments are no longer available for purchase.